An engineer at a garden-planning app has heard about an experimental capability and wants to try it on Claude Models on Google Cloud (Anthropic managed). Before writing code, she asks whether her current Google Cloud role is the only thing standing between her and `/v1/dreams`.

Two things are involved. Dreams is a research preview feature, so access has to be requested. The caller also needs the IAM permission for each route:

| Permission | Route | Roles |
| --- | --- | --- |
| `dreams.create` | `POST /v1/dreams` | Admin, User |
| `dreams.get` | `GET /v1/dreams/{dream_id}` | Admin, User, Viewer |
| `dreams.list` | `GET /v1/dreams` | Admin, User, Viewer |
| `dreams.archive` | `POST /v1/dreams/{dream_id}/archive` | Admin, User |
| `dreams.cancel` | `POST /v1/dreams/{dream_id}/cancel` | Admin, User |

With `roles/claude.viewer` she could only read and list dreams. Creating, cancelling or archiving one takes `roles/claude.user` or `roles/claude.admin`.